An escape-room franchise has built a second internal server, this one for puzzle hints, and the developer assumes that letting Claude use it means uninstalling everything and starting over. A reinstall is unnecessary. On an MCP tunnel on Claude Platform (research preview) deployed with the Anthropic Helm chart, routes, replica count and NetworkPolicy are routine changes: edit `values.yaml`, here by adding an entry under `gateway.config.routes`, and upgrade the running release.

```bash
helm upgrade mcp-tunnel \
  oci://us-docker.pkg.dev/anthropic-public-registry/charts/mcp-tunnel \
  --version 2.1.0 \
  -n mcp-tunnel \
  -f values.yaml
```

Every `helm upgrade` should carry `--version`, because without it Helm can pull a newer chart than intended while applying a small edit. The `values.yaml` file should also be complete; relying on `--reuse-values` instead can silently keep routes that were deleted.